The `countTokens` call in the Claude API TypeScript SDK receives three facts about a planned request. `model` is the model ID, here `claude-opus-5-6`. `messages` is the conversation, an array of turns. `system` is the system prompt. The method is awaited, and its result, stored below as `countResponse`, reports the number of input tokens in `countResponse.input_tokens`.

```typescript
const countResponse = await client.messages.countTokens({
  model: "claude-opus-5-6",
  messages: messages,
  system: system,
});
```